Omar has an empty `main.go` open and a plan: a Go program that lets Claude for Desktop answer questions about US weather alerts for his landscaping crew. He isn't sure which packages to pull in or where the data comes from.

The Model Context Protocol (MCP) weather server in Go begins its `main.go` like this:

```go
package main

import (
	"cmp"
	"context"
	"encoding/json"
	"fmt"
	"io"
	"log"
	"net/http"
	"strings"

	"github.com/modelcontextprotocol/go-sdk/mcp"
)

const (
	NWSAPIBase = "https://api.weather.gov"
	UserAgent  = "weather-app/1.0"
)
```

The last import is the MCP Go SDK, installed beforehand with `go get github.com/modelcontextprotocol/go-sdk/mcp`. `NWSAPIBase` is the base address of the National Weather Service API, and `UserAgent` is the value the server sends in the `User-Agent` header of its requests. The project requires Go 1.25 or higher.